Wrapped around every Claude call in a wilderness-survival guide is a hand-written loop: check whether the reply was declined, then send the question again to a different model. The developer wrote it because the app runs on Vertex AI, where the built-in option she had read about was not offered.

That option is the server-side `fallbacks` parameter, a Claude API beta recommended for `claude-fable-5-2` code, which re-runs a request on a fallback model inside the same call after a policy decline. It is unavailable on Amazon Bedrock, Vertex AI and Microsoft Foundry, and the docs don't list it for Claude Platform on AWS.

For those four platforms, the alternative is `BetaRefusalFallbackMiddleware`. It provides refusal fallback from the client side. She registers it on her Python SDK client, sends no `fallbacks` parameter in the requests, and retires the hand-written loop.